**Seeing a model switch and releasing held messages in Claude Code**

When a flagged message puts a Claude Code session on another model, the user can see it from a persistent line in the footer, which goes away only after a model is chosen through the `/model` command. For messages that arrive from other sessions and are held, the prompt gained an option labelled "Always deliver". Both additions shipped in Claude Code version 2.1.332.